The Analytics page in Claude for Government, which shows organization owners their organization's requests, tokens and spend, compiles its usage figures from the same metering that enforces users' spend limits. The page's Overview tab displays times in the time zone of the browser that the viewer is using.